**Another process changed the resource first**

Two workers in the same system might update one Claude API resource at the same moment, or a worker might submit a value that has to be unique after something else has claimed it. In both situations the request clashes with the resource's present state. Settle the clash before trying again. The API reports these cases as status 409 with the type `conflict_error`.